Time at limit, found on the Usage page in Claude Enterprise, shows how often members reach their spend limits. Admins managing user-level caps should check it monthly and also watch for users consuming very little, who may not be activated yet. Power users such as engineers, data scientists, and researchers can be given higher or uncapped individual limits, offset by making sure they use the right Claude model for each task.